`organization_id` on List Plugin Shares (`GET /v1/organizations/plugins/{plugin_id}/shares`) in the Claude Plugins API, for Claude Enterprise organizations, is restricted for most keys. Only a `read:org_audit` or `read:compliance_org_data` key created for all of a parent organization's linked organizations may point it at a child organization. Any other key may pass only its own organization's ID, and another organization returns 404. The parameter is optional in general, but a key with no organization of its own must always pass it.